Certificates sit in a `data` folder and a YAML config sits in `config`, but the developer of a wedding-catering planner cannot tell how either gets inside the container that handles Claude's traffic. Her first idea was baking them into a custom image.

The quickstart for MCP tunnels on Claude Platform (research preview) mounts them instead. The `mcp-proxy` service, which terminates inner TLS in front of a private MCP server, looks like this in `docker-compose.yaml`:

```yaml
mcp-proxy:
  image: us-docker.pkg.dev/anthropic-public-registry/images/mcp-proxy@sha256:d243d30642d39857a0579e465cb3b9bf3ae7c1141e83143bb6856777a31467a5
  volumes:
    - ./config/mcp-proxy.yaml:/etc/mcp-gateway/config.yaml:ro
    - ./data:/data:ro
  restart: unless-stopped
```

Both volumes end in `:ro`, which makes them read-only. The first places her local `mcp-proxy.yaml` at `/etc/mcp-gateway/config.yaml` inside the container, under a different file name. The second exposes the `data` folder at `/data`, where the proxy config looks for the TLS certificate `/data/tls.crt` and the key `/data/tls.key`.